**Final output of idea-generation**

The idea-generation skill in Anthropic's anthropics/financial-services repository ends its workflow with four deliverables. The first is a shortlist of 5-10 investment ideas, each with a one-page summary. The second is documentation of the screening criteria and methodology. A comparison table across all ideas comes third, and the fourth is a prioritized list showing which ideas to research first.